**A wait call's answer stays in the message**

A wait call's answer is the result that the application returns when Claude calls `wait` during async tool work on the Claude API. It records how that wait ended. For that reason it is kept even when a new result is placed beside it. This comes up after a Claude response is left out of `messages`: the application adds or replaces one call's result in the last `user` message and leaves every other block there as it was.